A junior developer is told to study how the Model Context Protocol (MCP) retires features. He spends an afternoon hunting for sample code or a repository that implements the rules and finds none.

None exists to find. SEP-2596, the Specification Feature Lifecycle and Deprecation Policy created 2026-04-17, defines a process and has no reference implementation. Its concrete output is a set of specification edits that apply the policy to two existing informal deprecations: the HTTP+SSE transport and the `includeContext` values `"thisServer"` and `"allServers"`. Those edits were set to land directly in `draft/` when the SEP reached Final, with no separate implementation gate.

He should study those edits instead: a registry of deprecated features seeded with both, a "Deprecated" changelog heading, prose notices, and an `@deprecated` annotation on the `includeContext` property. HTTP+SSE has no schema types, so it is annotated in prose only.